**`coordinator` on either side of an update**

The `coordinator` type switches off merging for an agent's `multiagent` block, the field that lets a Claude Managed Agents (beta) agent hand work to other agents. It is enough for one side to use it: the stored block or the block in the update. In both cases the update replaces the stored block as a whole, and any setting missing from the update takes its default. Merging requires `multiagent_20261001` on both sides instead.